# Three stages of a customer-managed key on Claude Platform on AWS

Claude Platform on AWS has full feature parity with the first-party Claude API, apart from its listed feature limitations. Customer-managed encryption keys (CMEK) are available there under AWS-specific rules. A key passes through three stages.

**Stage 1: creation in AWS KMS.** AWS KMS is the only accepted origin, since keys held in Google Cloud KMS or Azure Key Vault cannot be registered. The key must meet these conditions:

- It is a single-region key.
- It is in the same AWS account as the workspace it will be attached to.
- It is in the same region as that workspace.
- Its key policy grants access to the service principal `aws-external-anthropic.amazonaws.com`.

**Stage 2: registration.** The key is registered in the Claude Console or through the external key endpoints, which are authorized by IAM actions. A problem in the key policy does not surface here, so a successful registration is no proof that the policy is correct.

**Stage 3: attachment to a workspace.** Attachment is also done in the Claude Console or through the external key endpoints. The attach call runs an encrypt/decrypt round with the key, and that round serves as the validation. The platform has no separate validation step between registering and attaching.

As an example, an administrator who forgot the service principal in stage 1 learns of the mistake in stage 3, when the attach call exercises the key.